**A team asked me to approve a "custom connector" for Claude. I administer our Claude Enterprise organization but I'm not a developer. Do I need to know how it works?**

You should understand the basics before approving it. A connector gives Claude access to another application, and custom connectors are built and added using remote MCP. MCP is the open standard that connectors are built on.

Learning how a custom connector is built and added tells you what you are actually approving for your organization. Anthropic's guide "Get started with custom connectors using remote MCP" covers both steps, so read it before you make the call on the team's request.